Skipping setup is possible when the interpreters, compilers, database software and command-line utilities are present from the first command. Claude Managed Agents (beta) offers that starting point in sandboxes hosted by Anthropic, which are isolated Linux containers with a comprehensive toolset installed ahead of time. On the developer's own infrastructure the picture changes: such self-hosted sandboxes do not inherit that toolset, and the worker determines their contents. The environments that get the ready-made container are the `cloud` environments.